A freelance developer is registering a Zoom app for a dental practice's phone system and needs to know which permission strings each API call asks for. She has the partner-built Zoom plugin for Claude from the anthropics/knowledge-work-plugins repository, and the lookup she needs is in its file `skills/oauth/references/granular-scopes.md`.

That file, titled "Granular OAuth Scopes", is a set of two-column tables that pair each Zoom API endpoint with the granular scopes listed for it. It names Zoom's developer documentation page on granular OAuth scopes (https://developers.zoom.us/docs/integrations/oauth-scopes-granular/) as its source. Under Zoom Phone she finds tables for Call Logs, Call Queues and Carrier Reseller endpoints, among others. To use it, she finds the endpoint name in the left column, for example List call queues, and reads across to `phone:read:list_call_queues:admin` or `phone:read:list_call_queues:master`.